# Meeting minutes: admin turnover across our two Claude organizations

**Attendees:** Farah (IT), Olu (platform), Henrik (operations)

**Background.** The company runs a Claude Console organization for API work and a Claude Enterprise organization on claude.ai. One colleague is an admin in both and is leaving. The group discussed how much of the removal can go through the Admin API, which manages organization members programmatically.

**1. Credentials.** Henrik asked whether one key covers both organizations. Olu explained that the Enterprise organization uses an Enterprise Admin API key, created in claude.ai, in place of the Console Admin API key or `org:admin` sign-in that Console admins use. Henrik then asked to create the Console Admin API key himself. His role is `billing`, and only a member with the admin organization role can create one, so Olu will do it.

**2. Removal in the Console organization.** Olu reported that the Admin API can remove an admin there, but only with the right credential. He added a caveat: in a few organizations the request returns a 400 error whichever credential is used. The group agreed to treat the removal as unconfirmed until the response shows success, because a failed request leaves the access in place.

**3. Removal in the Enterprise organization.** Farah confirmed that the Admin API doesn't support removing admins of a Claude Enterprise organization. The step is done in claude.ai organization settings at https://claude.ai/admin-settings.

**Actions**

- Olu confirms which credential the Console removal needs, sends the request, and reports the result, including any 400 error.
- Farah removes the departing admin in claude.ai organization settings.
- Henrik updates the leaver procedure to list the two removals as separate steps, with the Enterprise one marked manual.